Every token presented to the web console of a self-hosted Claude Managed Agents server is compared with a single audience value, chosen by position. People reach the console through the application registered in the identity provider for logging in from a terminal, so its audience has to be the value in that position. In practice, place it at the top of `audiences` in the issuer entry, since the console validates against the first item.